Drawing on shared content is available only on Windows in the Zoom Meeting SDK, and its navigation path depends on whether the app needs Custom UI annotations. The Zoom plugin in the knowledge-work-plugins repository from Anthropic describes a one-step route for annotations in general: call `GetAnnotationController()` on `IMeetingService`. Custom UI annotations add a second call on the object returned by the first, and that call is `GetCustomizedAnnotationController()`.